**Can we start sending PHI to Claude Fable 5.2 while our request with Anthropic is still being processed?**

No. Wait for confirmation first.

Claude Fable 5.2 is a Covered Model, so it requires 30-day data retention unless your organization qualifies to use it with zero data retention (ZDR). To use protected health information (PHI) with a model that requires 30-day retention, contact Anthropic support (`support.claude.com`) or your account team about a separate HIPAA-ready organization. Send no PHI until they confirm that organization is ready.

Turning on 30-day retention in an existing workspace isn't a substitute. If your Business Associate Agreement (BAA) covers PHI only when you use ZDR, PHI must stay out of any workspace with 30-day retention.